`web_fetch` treats two kinds of tool output differently on self-hosted Claude Managed Agents. A URL returned in a custom tool result can be fetched, while a URL that shows up only in an MCP tool result cannot. Besides custom tool results, the accepted origins are user messages, search results and pages that were already fetched. To have an agent read a URL from an MCP tool, send it in a user message.